**File restrictions on scanned skills**

The file restriction for scanned skills says what a skill served to Claude over MCP must leave out when Anthropic scans it. Three kinds of content are excluded:

* archives
* compiled or minified code
* system files such as `.DS_Store`

Anthropic scans skills from directory connectors, and from custom connectors in Enterprise organizations that have security scanning turned on. Claude Code doesn't apply this restriction to a server added directly with `claude mcp add`, so the developer has to check it.